Suppose that during testing of an Agent Skill, Claude opens the bundled files in a sequence the author never planned. The layout may be harder to follow than it seemed to the person who wrote it, and this signal is called an unexpected exploration path. In a different run, `SKILL.md` points to an important file and Claude does not follow the pointer. A possible remedy is a link that is stated more explicitly or placed more prominently. That second signal is known as a missed connection.